The web console that runs on a self-hosted Claude Managed Agents server does not bring an identity provider application of its own. It signs people in through the application registered for terminal login, which is the native ("public") application that developers use when they run `cma-server-admin login`. Registering that application is only part of the work for the console, because the console also has a sign-in setup of its own that has to be finished.